A Claude Enterprise MCP tunnel connects a private Model Context Protocol (MCP) server to claude.ai, where the server appears as a custom connector. That tunnel is for claude.ai. An organization that also wants to call the same server from the Messages API or from Claude Managed Agents sets up a second, separate tunnel, which is an MCP tunnel on Claude Platform.